**Q: Can I use the link to my exported Canva PNG as the image on a HubSpot post staged by canva-creator? I believe that works. Also, is there a caption limit?**

You're correct about the link. According to the HubSpot staging reference in the canva-creator skill of Anthropic's small-business plugin, `attachments[].url` must be a public URL, and a Canva export URL works for it. The sample post request fills the field with `<canva_export_png_url>`, the address of an exported PNG. There is a caption limit too: `content.body`, the string that holds the caption text, has a maximum of 2,000 characters.

```
"content": {
  "body": "<approved caption text>"
},
"attachments": [
  {
    "url": "<canva_export_png_url>"
  }
]
```